Ben develops on Windows and lets Claude Code work in a git worktree, a separate folder checked out from the same repository. Claude often starts a dev server there. When Ben quit and chose to remove the worktree, the folder sometimes stayed behind and he deleted it by hand.

Claude Code 2.1.286, released September 30, 2026, targeted this. The Remove worktree option of `/exit` was changed to run after Claude Code stops the servers and shells it started in that worktree. On Windows, those running servers and shells could keep the folder from being deleted.

On that version, Ben runs `/exit` and picks Remove worktree, and Claude Code shuts down its own processes there first. The change covers servers and shells that Claude Code started, not ones Ben launched himself.